**Q: Can I use a plain http callback for MCP event webhooks? Also, who rotates the signing secret, me or the server?**

Plain `http` does not work. SEP-3415, the Model Context Protocol (MCP) Events Extension (created 2026-10-05, status Final), requires TLS to protect event payloads and `delivery.secret` from eavesdropping in transit. Callback URLs are `https` only, and a non-`https` subscribe is rejected.

Rotation is your job as the client. The client supplies the signing secret, and each secret is per subscription, which limits the blast radius of a leak. Rotation is client-driven and has a dual-sign grace window. Optional asymmetric signing is available as defence in depth.